Reading what applies in a Slack channel doesn't reveal the instructions of a Claude Tag Bundle attached there, and a workspace's settings omit them as well. Validation code shouldn't be shared blindly between the two kinds of instructions either. A value made only of spaces wipes a channel's or workspace's instructions but earns a `400` when sent for a Bundle. The kind that stays out of those settings is Bundle instructions, managed through the beta Claude Tag API, open to Claude Enterprise organizations only.